**Deferring Claude's browser toolset for tool search**

Deferral of the browser use tool's definition for tool search is all or nothing across the enabled member tools. In a default `browser_toolset_20260801` setup on the Claude API, where `javascript_exec`, `file_upload`, `read_console` and `read_network` are off, that means 27 members each need the setting. Changing only `navigate` would leave the rest at the default of `false` and break the rule that enabled members agree. The setting in question is `defer_loading`, written under each member's name inside `configs`.